The effort parameter controls thinking depth on Claude Fable 5.2, and lowering it for particular turns is the recommended fix when easy requests take too long or cost too much. Prompt wording isn't a substitute. Claude Fable 5.1 usually obeys a line such as "answer directly without deliberating," but in Anthropic's testing that kind of line didn't stop Claude Fable 5.2 from thinking at `medium` effort and above.